A high-school librarian is preparing a short talk for teachers whose district is considering Claude for Work. One teacher insists that Claude is a giant filing cabinet that looks up and stitches together pages it once read, and the librarian wants Anthropic's own account of how it works.

Large language models such as Claude are trained on a variety of content, including text, images and multimedia, so that they learn the patterns and connections between words and content. Anthropic says this training matters for the model to perform effectively and safely. According to Anthropic, models do not store text like a database, nor do they simply "mash-up" or "collage" existing content. They identify general patterns in text to help people create new content, and once trained they do not have access to, or pull from, the original training data.